**When does the fallback model actually have to be on Claude's allowed list?**

*If Claude declines a request, can I retry on whatever model I like, or am I restricted?*

It depends on how you retry. On Claude Platform, each model has a set of permitted fallback models, the ones allowed to take over a request that it refused. That restriction applies in two cases: any model you put in a `fallbacks` list, and any retry that redeems fallback credit with a credit token. In both, the target must be a permitted fallback of the model you originally requested. If you send your own retry with no credit token, the restriction doesn't apply and you can choose any model.